An engineering manager asks his developers to label their Claude Code usage by project. Later he notices that the usage of one developer's parallel workers carries no label. That developer runs each worker in its own iTerm2 pane, with no tmux involved.

The gap comes from how split panes interact with usage tags. In Claude Code agent teams, an experimental feature enabled with `CLAUDE_CODE_EXPERIMENTAL_AGENT_TEAMS=1`, split-pane mode gives each teammate its own pane through tmux or iTerm2. Usage tags are set with the `/tags` command. Usage from teammates in iTerm2 panes without tmux isn't tagged.

Anyone who combines split panes with `/tags` should therefore use tmux. The developer doesn't have to leave iTerm2, because running tmux inside it counts:

```bash
tmux -CC
```